To keep the web fetch tool of a Managed Agents agent on Amazon Bedrock away from particular hosts, a configuration lists their domains as strings. Any URL on a listed domain, or on one of its subdomains, is then never fetched. In the Anthropic Terraform provider, that list is `blocked_domains` in the `web_fetch` config of the `anthropic_beta_bedrock_agent` resource, and it cannot be used together with `allowed_domains`.

```terraform
tools = [{
  agent_toolset_20260401 = {
    configs = [{
      web_fetch = {
        enabled         = true
        blocked_domains = ["ads.example.com"]
      }
    }]
  }
}]
```